A team building on Managed Agents cannot have Claude search a tool catalog and load definitions on demand with Anthropic's built-in search, because Managed Agents lacks that feature. The same team can get it by sending requests to `/v1/messages`, the Messages API endpoint, whichever model the request names. The feature in question is the tool search tool, which all models support through the Messages API.